**I have the developer role, yet marking a customer for ZDR still returns 403. What else causes that? And should I retry?**

On the Claude API, a user profile update that marks zero data retention (ZDR) eligibility has two `403` causes. One is a credential without the role it needs, which is developer or higher. The other is that your organization can't mark end customers. For that case, verify that your company accepted the Platform Zero Data Retention terms and that the credential belongs to the organization serving your end customers.

The status that calls for a plain retry is `503`. It means Anthropic couldn't check your access, so send the request again. The update also needs the `platform-efs-attestation-2026-11-05` beta header, though omitting it gives a `400` rather than a `403`.